**How to hand documents to Claude**

Before Claude can compare vendor proposals, it needs the proposals themselves as context. There are two ways to get them into a chat. One is to drag the files and drop them straight into the conversation. The second is the upload control, which is the (+) button in the chat: clicking it lets the user add files, such as the PDFs received from three payroll providers.